Elena, a climate analyst, uses programmatic tool calling with Claude and the code execution tool, version `code_execution_20250825`. Each follow-up request has to rebuild the Python variables from the step before, and she wants them to carry over.

The feature that fits is REPL state persistence in the Claude Messages API. With it, the state of the Python interpreter, such as variable bindings, persists across requests that reuse the container. Version `code_execution_20260120` adds it to `code_execution_20250825`, and `code_execution_20260521` has it too. Elena changes her `tools` entry:

```json
{
  "type": "code_execution_20260120",
  "name": "code_execution"
}
```

Two conditions hold. REPL state persistence applies with programmatic tool calling, and the requests must reuse the same container. For reuse, the Messages API has the optional `container` body parameter, a container identifier for reuse across requests, which Elena passes on each follow-up request.